**Reference: selected cookies on Anthropic websites, ordered by lifespan**

This table arranges four groups of cookies from shortest to longest life: Anthropic's first-party authentication cookies, its first-party security cookies, Intercom's cookies, and the marketing cookies of Twitter and Microsoft. Necessary cookies provide basic functionality and cannot be refused. Marketing cookies are not needed to deliver Anthropic's Services.

| Lifespan | Cookie | Party and purpose | Category |
|---|---|---|---|
| 1 hour | `sessionKeyV2` | First, authentication | Necessary |
| 12 hours | `activitySessionId` | First, authentication | Necessary |
| 1 day | `_uetsid` | Microsoft | Marketing |
| 1 week | `intercom-id-#######`, `intercom-session-#######` | Intercom, support preferences | Necessary |
| 1 month | `sessionKey` | First, authentication | Necessary |
| 90 days | `_uetmsclkid` | Microsoft | Marketing |
| 9 months | `intercom-device-id-#######` | Intercom, functionality and security | Necessary |
| 10 months | `anthropic-device-id` | First, security | Necessary |
| 348 days | `guest_id`, `guest_id_ads`, `guest_id_marketing`, `personalization_id` | Twitter | Marketing |
| 1 year | `anthropic-consent-preferences`, `cai_touch` | First, security | Necessary |
| 390 days | `_uetvid`, `MUID` | Microsoft | Marketing |
| 13 months | `__ssid` | First, security | Necessary |
| 400 days | `muc`, `muc_ads` | Twitter | Marketing |

Domains vary by group. The authentication cookies cover anthropic.com, claude.ai and console.anthropic.com, and Intercom's cover `.anthropic.com` and `.claude.ai`. Among the security cookies, `__ssid` is on anthropic.com and claude.ai, `anthropic-device-id` on claude.ai and console.anthropic.com, `anthropic-consent-preferences` on anthropic.com, claude.ai and claude.dev, and `cai_touch` on claude.ai. Twitter's 348-day cookies use `.twitter.com` and its 400-day cookies use `.t.co`. Microsoft's `_uet` cookies use claude.ai and claude.com, and `MUID` uses bing.com.